One configuration file drives a sports-recap generator that different customers deploy on different clouds. The developer hard-coded a single model string and now wonders whether it works everywhere Claude Opus 5 is offered.

Most platforms share one ID, and the two Amazon Bedrock options differ:

| Platform | Claude Opus 5 model ID |
| :-- | :-- |
| Claude API | `claude-opus-5` |
| Microsoft Foundry | `claude-opus-5` |
| Claude Platform on AWS | `claude-opus-5` |
| Claude Models on Google Cloud (Google managed) | `claude-opus-5` |
| Claude Models on Google Cloud (Anthropic managed) | `claude-opus-5` |
| Amazon Bedrock | `anthropic.claude-opus-5` |
| Amazon Bedrock (bedrock-runtime) | `global.anthropic.claude-opus-5` |

The fix is a per-platform setting with three possible values. Claude Platform on AWS uses the plain `claude-opus-5`, so being on AWS does not by itself call for a prefix. Only the Bedrock deployments need the longer strings.